**Worked example: pointing a colleague to Projects in Claude.ai**

Dana uses Claude.ai most days. Before a meeting she tells her teammate Luis that her conversations with Claude feel scattered and that she wants a tidier way to work. She has ten minutes free and asks what she should look at.

Luis begins with a learning resource, because her time is short. He sends her "Intro to Projects," a tutorial on Claude Academy at https://academy.claude.com/tutorials/intro-to-projects. The tutorial runs 7 minutes, which leaves her three to spare, and it is made for Claude.ai, the product she already uses.

Dana asks what the tutorial is about. Luis explains that Projects is a Claude.ai feature that can streamline her workflow with Claude, and that the tutorial shows how it leads to conversations that are better organized and more efficient.

His recommendation matched her request on three points:

1. Her complaint was about organization, and more organized conversations are one of the aims of Projects.
2. She works in Claude.ai, where Projects is a feature.
3. A 7-minute Claude Academy tutorial fit inside her ten free minutes.